A team moving a workload from the Messages API to Claude Managed Agents may try to carry over its `thinking` settings and find nowhere to put them. No such field exists in the agent definition, and the agent's reasoning before an answer cannot be switched off, because the product configures it and always runs with it enabled. One lever remains for making the agent think more on hard tasks or less on simple ones: the effort setting on the model that the agent uses.